The GitHub repository anthropics/life-sciences, home of the Life Sciences Marketplace for Claude Code, has been refocused on skills, which are domain-specific workflows that extend Claude's expertise. As a result it no longer carries MCP connector plugins. Anyone who installed one of those plugins will find that it no longer updates from this marketplace. Earlier versions remain available in the repository's git history.